`event_deltas[]=agent.thinking` gives a Claude Managed Agents (beta) client notice that a thinking block has started, and nothing more. The stream emits an `event_start`, the event that announces an upcoming event's type and `id`. It sends no `event_delta` events afterward, so there are no text fragments to accumulate. The preview concludes with a buffered `agent.thinking` event, which marks progress and holds no thinking content.